**Where Claude for Legal keeps plugin-specific and shared information**

Playbooks, review frameworks, house style and matter workspaces belong to individual plugins in Anthropic's Claude for Legal. They are called per-plugin practice profiles, and each plugin's folder is where they are stored. Facts of a different kind, the ones that do not change when a user moves from one plugin to another, go into a single file that the practice profiles sit alongside. That file is the Company Profile, described in its template as holding "the facts that are true regardless of which plugin you're using."